Effort on Claude Sonnet 5.5 defaults to `high`, and adaptive thinking is on by default for Claude API requests to that model. The effort levels were recalibrated from Claude Sonnet 5, so a level name shared by the two models does not refer to the same calibration. On the successor, Claude Sonnet 5.6, the default effort is `medium` instead of `high`.